**Q: Varying effort from message to message is the whole point of my tutoring app: light for small talk, heavier for proofs. The Claude API says "effort cannot change when thinking is disabled on this model". Must I give up the per-message changes?**

No, but thinking can't stay off. That 400 error comes from combining a per-message effort change with `"disabled"` (or `"between_tools"` on Claude Sonnet 5.5). If the changes matter to you, use adaptive thinking, which is what the message means by "enable thinking".

There are two ways to ask for it. Remove the `thinking` parameter from the request, or state it explicitly:

```json
{
  "thinking": {"type": "adaptive"}
}
```

The other route, for anyone who needs thinking off, is to remove the effort change and hold one level.